Someone who wants an issue triaged, a pull request reviewed, or a release cut for one particular official Model Context Protocol (MCP) SDK should not expect the MCP SDK Working Group to do it, since that work is out of the group's scope. The same holds for choices about that SDK's versioning and API design. All of it belongs to that SDK's own maintainers, who act autonomously. To find out who they are, check MAINTAINERS.md in the GitHub repository modelcontextprotocol/modelcontextprotocol.